Kenji tests online shops for a living. Each store lays out its pages differently, and he wonders how a browser agent can locate the button that puts an item in the basket from nothing more than a description of it.

The browser toolset in the Claude Messages API has an action for this, called `find`. It locates elements that match a natural-language description, such as "search bar" or "add to cart button", and returns up to 20 matches with element references.

```json
{"query": "add to cart button"}
```

An element reference is a string such as "ref_7" that identifies an element on the page. Actions such as `form_input` and `file_upload` take one as their target. Because of the cap, a catalog page with more than 20 matching buttons still yields no more than 20 matches from one call.